**I assumed disabled webhook endpoints don't count against the cap. We're close to the limit on org webhooks in the Claude API, so can I just disable a few old ones to make room?**

Disabling won't free a slot. The Claude API allows an organization at most 32 organization webhook endpoints, and that number includes both enabled and disabled ones. With 20 enabled and 12 disabled endpoints, for example, you are already at the maximum.

A single endpoint can list several event types in its `enabled_events` array, so you don't need a separate endpoint for each event type. Organization webhook endpoints are a beta feature created with `POST /v1/organizations/webhooks` and the header `anthropic-beta: webhooks-2026-10-07`. Anthropic turns them on for each organization, and they aren't offered to organizations with HIPAA readiness enabled.